`ANTHROPIC_GOOGLE_CLOUD_PROJECT` and `ANTHROPIC_GOOGLE_CLOUD_WORKSPACE_ID` configure the `ant` CLI for Claude Models on Google Cloud (Anthropic managed). The workspace ID has the form `wrkspc_...`. Sign in with Google first, then export both variables:

```sh
gcloud auth application-default login

export ANTHROPIC_GOOGLE_CLOUD_PROJECT=my-project
export ANTHROPIC_GOOGLE_CLOUD_WORKSPACE_ID=wrkspc_...
ant models list
```

From then on, `ant` routes its requests through the Google Cloud gateway and keeps the Google access token fresh. An API key, an auth token or a `--profile` profile would take precedence over this setup.